Claude Code is now included in the Claude for Government Desktop app, according to Anthropic. Its sign-in and its inference both run through the FedRAMP High boundary. Claude for Government is Anthropic's FedRAMP High authorized product, FedRAMP being a certification for cloud services, and it runs in the Claude Desktop app connected to a dedicated government environment.